**Turning hyperlinks off and getting the real `which`**

Commands run by Claude Code's Bash tool get the system `which` command or the zsh builtin, because the tool's shell clears any alias or function of that name that it inherits. To switch hyperlinks off, a user can give the value `false`, `no` or `off`, each of which used to turn them on, to `FORCE_HYPERLINK`. Version 2.1.314 made both changes.

```
FORCE_HYPERLINK=off
```